**Bringing evidence into litigation work with Claude**

Getting the right evidence in front of Claude during litigation work is the role that one firm gave to Everlaw, which makes its tool available through an MCP (the open Model Context Protocol brings outside data into Claude). The firm said this unlocked additional power in the many litigation workflows where it was using Claude. That firm was Holland & Knight, quoted on Anthropic's Claude for legal teams page.